**Q: I'm writing my first MCP server. When a client cancels a request that I've nearly finished, is it fine to send the result anyway, just in case it's useful?**

No. SEP-2575 ("Make MCP Stateless", Final, created 2025-06-18) sets two rules for a Model Context Protocol server after a cancellation. The server SHOULD stop working on the request as soon as practical, which leaves some room for how quickly the work winds down. The server MUST NOT send any further messages for that request, and this rule is strict. Both rules apply however the cancellation arrived: a closed SSE response stream on HTTP, or `notifications/cancelled` on STDIO. Confirm against the current MCP specification, since SEP-2575 does not reflect changes made after it was finalized.